**Can Claude API calls show up inside my existing request traces?**

*Our checkout service already has traces, but the part where it calls Claude is a blank gap. The agent also runs tools, and I can't tell which step is slow.*

Yes. With OpenTelemetry, the Anthropic SDK can emit one span for every request it sends and one for every tool use that the SDK's tool runner runs. A span is the unit of work that a trace is built from. These spans appear in your observability platform nested within your application's own traces, so the Claude requests and the tool uses sit inside the checkout trace instead of leaving a gap. The SDK uses the tracer provider that your application registers, which means your SDK calls stay the same.